Three days after launch, Aisha's language-practice app has a sign-up chart that climbs steeply, and she is ready to tell her co-founder that the market has spoken.

Anthropic's Founder's Playbook for AI-native startups warns that early traction is not the same as product-market fit, which it defines as proof that an identifiable group returns, pays or refers others. Launch energy, the playbook says, comes from ephemeral forces: the founder's friends, prospective buyers at an investor's other portfolio companies, or a Hacker News headline that drives a spike.

None of these reliably predicts what happens at week six or week twelve, once the initial boost has faded. The playbook also notes that early momentum is psychologically powerful, since shipping feels like confirmation of having been right all along. Aisha should treat her chart as launch energy until retention, revenue or referral shows otherwise.